**Decision guide: which claims the Claude Cowork usage figures support**

In "How people are using Claude Cowork," Anthropic reported how sessions of Claude Cowork, its agentic tool in the Claude chat interface, were spread across 20 categories of work during May 11–31, 2026. These checks apply before quoting a figure.

**Is the claim about a type of work in the sample?** The data supports it. It is accurate to say that customer support was 0.8% of sampled sessions, or that meeting and conversation intelligence was 1.8%.

**Is the claim about a job title?** The data does not support it. Anthropic's taxonomy sorted sessions by the work performed and not by the title of the person performing it. The 0.8% figure describes customer support work; it is not a count of people employed as support agents.

**Is the claim about total volume or growth?** The data does not support that either. Sampling was capped at a fixed maximum number of sessions per hour, so the 1.2 million sessions and more than 600,000 organizations do not reflect total Cowork usage or growth. The cap also left busier hours somewhat underrepresented compared with quieter ones.

**Does the claim turn on a borderline session type?** It needs a caveat. No human reviewer assigned the labels; an automated system did, and Anthropic warned that any classifier could have errors. Where several categories were plausible for a session, the taxonomy's definitions shaped the result.